**Reference Comparison: Four Families of Lucid Connector Tools**

The Lucid connector for Claude publishes its tools as one list of names in the Claude marketplace. Apart from the tools named for specific diagram types, the names sort by subject into four families.

| Family | Tools |
|---|---|
| Building a diagram from another input | `lucid_create_diagram_from_mermaid`, `lucid_create_diagram_from_specification`, `lucid_convert_svg_to_diagram` |
| Documents and folders | `lucid_create_blank_document`, `lucid_create_document_from_template`, `lucid_copy_document_style`, `lucid_get_document_metadata`, `lucid_create_folder`, `lucid_list_folder_contents` |
| Sharing, export and comments | `lucid_create_document_share_link`, `lucid_export_document_as_PNG`, `lucid_fetch_item_image`, `list_document_threads`, `list_document_thread_comments` |
| Import, integration and retrieval | `import-claude-board-from-url`, `lucid_import_integration_cards`, `lucid_list_integrations`, `lucid_get_script_catalog`, `fetch`, `get_mcp_resource` |

The first family has three tools, each named for its input: Mermaid (a text syntax for diagrams), a specification, or SVG (a vector image format). Two of them use the verb "create," while the SVG tool uses "convert."

Six tools make up the document and folder family. Four concern documents (blank, template, style and metadata), and two concern folders (creating one and listing its contents).

In the sharing family, five tools cover a share link, an export to the PNG image format, an item image, document threads and the comments in a thread. Image formats therefore appear on both sides of the list, with SVG named as an input and PNG named as an export.

The last family also has six tools. Two are named for importing, one for listing integrations, one for a script catalog, and the remaining two, `fetch` and `get_mcp_resource`, for retrieval.